A Claude API request from Go can fail after 10 minutes without response headers even though it was given a longer `option.WithRequestTimeout()`. The request timeout doesn't lift the header limit built into the Anthropic Go SDK's default HTTP client. Waiting longer requires a second option alongside the timeout: supply a custom HTTP client through `option.WithHTTPClient()`. A plain `&http.Client{}` is enough, written as `option.WithHTTPClient(&http.Client{})`.